**Q: I thought I'd need a completely separate course to learn MCP. Does the Vertex AI one touch it at all?**

It has a full module on it. The Claude Academy course "Claude with Google Cloud's Vertex AI" includes "Model Context Protocol", the open standard abbreviated MCP. The module introduces MCP and MCP clients, then covers project setup, defining tools with MCP, the server inspector and implementing a client. Resources get two lessons, one on defining them and one on accessing them. Prompts are treated the same way, with "Defining prompts" followed by "Prompts in the client". An MCP review and a quiz finish the module.